# Review Note: Correcting a Credit Line for a Workshop Announcement

A district coordinator drafted a credit line for a staff workshop based on the Claude Academy course AI Fluency for pK-12 Train the Trainer, which prepares pK–12 educators to lead AI fluency training for their colleagues.

**Draft:** "Materials by Anthropic, who invented the AI Fluency Framework. Public domain."

The draft has three problems.

**A copyright holder is missing.** AI Fluency for pK-12 Train the Trainer is copyright 2026 Anthropic and the American Federation of Teachers. The AFT partnered with Anthropic on the course, so both names belong in the line.

**The framework is credited to the wrong party.** The AI Fluency Framework on which the course is based was developed by Prof. Rick Dakan of Ringling College of Art and Design and Prof. Joseph Feller of University College Cork.

**The license is wrong.** The course is not in the public domain. It is released under the CC BY-NC-SA 4.0 license, and the credit should name that license exactly.

**Revised:** "This workshop uses AI Fluency for pK-12 Train the Trainer, copyright 2026 Anthropic and the American Federation of Teachers, released under CC BY-NC-SA 4.0. It is based on the AI Fluency Framework developed by Prof. Rick Dakan (Ringling College of Art and Design) and Prof. Joseph Feller (University College Cork)."

If the announcement also has room for the course's origin, one more accurate sentence can follow: "The course adapts AI Fluency for pK–12 Educators into a train-the-trainer format."